A film-production scheduler on Claude Fable 5 already appends new instructions as system messages partway through a chat, and its cache survives. Its developer assumes the same trick will raise effort when a rain delay scrambles the whole shooting calendar.

The two features have different model lists. Claude Fable 5, Claude Mythos 5 and Claude Opus 4.8 support mid-conversation system messages on the Claude API, but they are not among the models listed for the cache-preserving effort message:

```json
{"role": "system", "content": [], "output_config": {"effort": ...}}
```

That message, behind the beta header `mid-conversation-output-config-2026-07-01`, is available on Claude Fable 5.1 and 5.2, Claude Mythos 5.1 and 5.2, Claude Opus 5, 5.5 and 5.6, Claude Sonnet 5.5 and 5.6, and Claude Haiku 5.5 (thinking on only).

The scheduler can move to a listed model such as Claude Fable 5.1. If it stays on Fable 5, it should keep effort fixed, since a top-level change invalidates the messages cache.